`contact_center_routing_profile:write:admin` is a classic OAuth scope for Zoom Contact Center, described as "Edit agent routing profile". Its associated APIs reach further than that description: they create, update and delete agent routing profiles and also create, update and delete consumer routing profiles, six APIs in total. The scope is listed in the oauth skill of the Zoom plugin in anthropics/knowledge-work-plugins.